`POST /v1/organizations/spend_limits` sets a per-user spend limit override, which is a limit for one member of a Claude Enterprise organization. It belongs to the Spend Limits API (Claude Enterprise organizations only) and requires an Enterprise Admin API key with the `write:spend_limits` scope. The operation is an upsert keyed on `(scope, period)`: `scope` identifies the user, and `period` is the recurring window over which the limit is enforced. When that user and period already have a limit, the request overwrites it in place.